**External guests and Claude Meetings activity**

A member can keep a list of external guests they trust for meetings. Putting someone on it is logged by the Claude Compliance API as `meeting_trusted_guest_added`, and taking someone off as `meeting_trusted_guest_removed`. Telling the Claude Meetings assistant whether an outside guest counts as a colleague within a meeting falls under a different, broader type. That same type also captures pause and resume requests and the assistant joining, not joining or leaving. In the `activity_types[]` filter of `GET /v1/compliance/activities`, its name is `meeting_assistant_updated`.